**Worked example: a nightly dependency audit with Claude Managed Agents**

Suppose a team wants Claude to inspect a project's dependencies every night, look up release notes on the web, run the test suite and write a summary. A run may take an hour and needs dozens of tool calls. Claude Managed Agents, Anthropic's beta agent harness, fits this shape of work, since it is meant for tasks lasting minutes or hours with multiple tool calls. It also suits work that needs a filesystem and conversation history that persist over several interactions.

**What the team does not build.** Managed Agents supplies the agent loop, the sandbox, tool execution and the runtime. Within that managed setting Claude can read the project files, run commands, browse the web and execute code securely, which covers every step of the audit.

**Where it runs.** The team chooses a cloud sandbox. Cloud sandboxes are secure, include preinstalled packages and have network access. Self-hosted sandboxes are the alternative, running on infrastructure the customer controls for compliance or data-residency reasons, and this team has no such requirement.

**How it recurs.** Managed Agents has a feature called scheduled deployments, which runs an agent repeatedly on a cron schedule. The nightly cadence is therefore handled by a scheduled deployment.

**What one run looks like.** Work takes place in a session, meaning a running instance of the agent inside the environment, which performs the audit and generates the summary as output. A session references the agent definition and the environment configuration.

**The next morning.** Because the service retains each session's event history, an engineer can fetch the complete record and see the tool results behind the summary.